An engineer at a small startup must pick one language model from several for a feature that answers questions about a database. He wonders which qualities a much bigger data company weighed when it faced the same choice.

Snowflake's decision is recorded in Anthropic's customer case study. After evaluating multiple AI models, Snowflake integrated Claude into Cortex Analyst, and the stated reason was Claude's performance in reasoning and coding. Cortex Analyst lets Snowflake customers convert natural language queries to SQL, the query language of databases, on complex databases. The model that a Snowflake representative singles out in the case study is Claude 3.5 Sonnet: Arun Agarwal, Lead Product Marketing Manager for Cortex AI, praised its advanced reasoning capabilities and high coding proficiency. The case study adds that security also played a crucial role in the decision.